A startup founder is torn between building a support tool for every industry and building one for a single sector that she knows well. She looks for a company that picked the narrow path and for the reason it did so.

Gradient Labs is an example. Anthropic's case study reports that the company focused specifically on financial services rather than building a generic solution. The reason was its deep understanding of the regulatory requirements in that sector, such as detecting vulnerable customers and preventing unauthorized financial advice. That knowledge allowed Gradient Labs to build appropriate guardrails, meaning controls on what the AI does, from the start. Its customer support platform, most of which is powered by Claude, serves financial institutions and follows their standard operating procedures.